**We maintain Claude agents in several languages. What's the "compact now" method called in each SDK?**

On-demand compaction, where you choose when the beta tool runner shortens the conversation, uses one helper whose spelling follows the language:

| SDK | Helper |
|---|---|
| Python | `compact_before_next_turn()` |
| Ruby | `compact_before_next_turn` |
| TypeScript, Java, PHP | `compactBeforeNextTurn()` |
| C#, Go | `CompactBeforeNextTurn()` |

After the call, the runner compacts before its next turn. Two conditions apply everywhere. The call needs a beta header, and it doesn't work while the runner's `context_management` parameter holds a `compact_20260112` entry, the setting for token-threshold compaction. Leave that entry out of any runner that should compact on demand.